**Q: Two tiers of memory in the productivity plugin's memory-management skill. Which two, and where are the files?**

The first tier is working memory, a `CLAUDE.md` file in the current working directory. Anthropic's memory-management skill, part of the productivity plugin in anthropics/knowledge-work-plugins, calls this file the "hot cache", meaning a short store of the most frequently needed people, terms and projects that gets checked first. The second tier is deep memory, a `memory/` subdirectory that holds the full knowledge base, including the complete glossary and detailed files on people, projects and company context. Working memory is meant to stay small, while deep memory carries everything else.